**Reprise plugin for Claude: which tools cover clone debugging, and which cover snippets?**

Four tools on the Reprise plugin's Claude marketplace listing carry the `clone_debug_` prefix, and three carry the `clone_snippet_` prefix. The debugging group is `clone_debug_start`, `clone_debug_stop`, `clone_debug_errors` and `clone_debug_routes`. The snippet group is `clone_snippet_read`, `clone_snippet_write` and `clone_snippet_compare_routes`. Watch the two names that end in "routes": `clone_debug_routes` belongs with the debugging tools, while `clone_snippet_compare_routes` belongs with the snippet tools. All seven are part of the larger `clone_` family of tools in Reprise, a plugin for building product tours and live sales demos.